**Can Claude tell me whether a picture was made by AI?**

*Our marketplace gets uploads that look synthetic. Since Claude is an AI, I figured it could spot the generated ones if I send them through the Claude API and ask.*

Don't build your check on that. Claude cannot determine whether an image is AI-generated. If you ask, its answer might be incorrect, so a verdict of "real" or "generated" is not evidence you can act on. Anthropic's guidance is explicit that Claude should not be relied on to detect fake or synthetic images. Its vision capability can still interpret and analyze what an uploaded picture shows, but your marketplace needs some other way to decide whether a picture is authentic.